Card messages for a florist's bouquets are drafted by Claude, and the shop's tech-minded co-owner wants to try the generator against the holiday campaign's workspace with his own key. The workspace ID is correct, yet the call is refused.

His personal Developer API key acts as him, with his roles. In the workspace named by the `anthropic-workspace-id` header he holds Workspace User, which can't send Messages requests. Workspace Billing can't send them either. The Claude API responds with a 403 `permission_error` and a message such as:

`The account linked to this API key does not have permission for this endpoint.`

A 403 here points at the key owner's role in that workspace, so editing the header's format won't help. The request has to come from a key whose owner has a role there that allows API use.